**Why does the Anthropic Ruby SDK spell the system prompt argument for Managed Agents as `system_:`? It looks like a typo and I'm tempted to clean it up.**

Leave the underscore in, because it's deliberate. Ruby already has a built-in method called `Kernel#system`, and the SDK adds a trailing underscore to its parameter so that it does not shadow that method. Write `system_:` throughout Claude Managed Agents code in Ruby, both when creating an agent and when updating one:

```ruby
updated_agent = client.beta.agents.update(
  agent.id,
  version: agent.version,
  system_: "You are a helpful coding agent. Always write tests."
)
puts "New version: #{updated_agent.version}"
```

The SDK follows the same convention for its send method, which is written `send_(` to avoid shadowing `Kernel#send`.